**What happens when two of my sources show different revenue? Can I trust whichever number Claude Cowork puts on the slide?**

Check it before you share the deck. In Claude Academy's board-deck example, Claude Cowork chooses one figure and notes the discrepancy in the Excel data appendix. The finance report on Google Drive showed $4.2M, while the Looker dashboard showed $4.6M. Claude used $4.6M because the gap was Apex partnership revenue that closed after the report was finalized.

The verification is yours to do. Open the revenue reconciliation tab in the appendix, and confirm that the chosen figure matches the system you treat as the source of truth. Then spot-check the slide that cites it.